A fact-checker at a science newsletter searched a PDF for a sentence from Claude's answer and did not find it word for word. He was searching with the wrong field. In a Claude API response with the citations feature enabled, a text block's `text` is Claude's own wording of a claim. The supporting passage from the document sits in the citation's `cited_text`. One block printed in the Claude Cookbook's PDF example (Python, set to `claude-sonnet-5-5`) shows the difference:

```
text:       "In this phase, they sample from an initial model, generate self-critiques and revisions, and then finetune the original model on revised responses."
cited_text: "In the supervised phase we sample from an initial model, then generate\r\nself-critiques and revisions, and then finetune the original model on revised responses. "
```

For verification he reads `citation.cited_text` beside `content.text` and compares the two. Citations are supported on all current Claude models.